The escalation path in SEP-2149 (Final, created 2025-01-15) sorts disagreements in Model Context Protocol (MCP) groups into two kinds. Technical and design disagreements within a group's scope should be resolved locally before Core Maintainers are involved. Working Groups do this through lazy consensus → vote → escalation, and an Interest Group's Facilitator should first attempt rough consensus. Five kinds of disagreement should go directly to Core Maintainers: scope disputes, authority disputes, cross-group conflicts, code of conduct or behavioral concerns, and membership or participation disputes.